**When the status code does not decide a retry in Java**

A 5xx response from the Claude API usually leads the Anthropic Java SDK to try again, since server errors are among the statuses it retries, along with 408, 409 and 429. The status is not always the deciding input, though. A response may carry an explicit `true` or `false` instruction about retrying, and the SDK obeys that in place of the status. The header holding this instruction is `x-should-retry`.